Expecting web fetch to read a page on `github.com` just because package manager hosts are open to the sandbox would be a mistake. In a `limited` Claude Managed Agents (beta) environment, that access is for code in the sandbox, and the web search and web fetch tools gain no hosts from it. Permitting MCP servers gives them none either. The two settings that leave the web tools' hosts unchanged are `allow_package_managers` and `allow_mcp_servers`.